A month has passed without a peep from a photo-printing shop's alert for unexpected editors of security sign-offs. Its owner can't tell whether all is calm or the alert is broken.

A staged change settles it. The Security posture allowlist rule runs on Compliance API Activity Feed activities stored in a security information and event management (SIEM) system, where `allowed_user_ids` is your own list:

```sql
type == "org_security_control_attestation_updated"
AND actor.type != "system_actor"
AND NOT (actor.type == "user_actor" AND actor.user_id IN allowed_user_ids)
```

1. Choose someone who can attest (sign off on a security control) and isn't on the list.
2. Pick a control that has no attestation and whose result no one relies on.
3. Have that person attest to it, then clear the attestation.

Until cleared, the attestation can change that control's result. Both activities can take a while to reach the Activity Feed.